To see which arguments a tool was called with in Cowork's OpenTelemetry events, a Team or Enterprise admin selects the **Tool inputs** checkbox under **Content capture**, which corresponds to `toolDetails` in the device-level `otlpContentCapture` key. For the text that the model wrote back, the checkbox is **Claude's responses**, equivalent to the key's `assistantResponses` category. Both checkboxes sit in the Cowork item under **Monitoring** in **Organization settings > Data and privacy**, for organizations where the checkboxes are available.